`authorization_token` on a `github_repository` resource is the token that the mounted repository carries in a Claude Managed Agents (beta) session. It is specified separately from the credential for the GitHub MCP server. That MCP credential is stored in a vault, which the session attaches through `vaultIDs`. This PHP SDK call shows both places:

```php
$session = $client->beta->sessions->create(
    agent: $agent->id,
    environmentID: $environment->id,
    asyncTools: ['type' => 'enabled'],
    vaultIDs: [$vault->id], // GitHub MCP credential
    resources: [
        [
            'type' => 'github_repository',
            'url' => 'https://github.com/org/repo',
            'mount_path' => '/workspace/repo',
            'authorization_token' => 'ghp_your_github_token', // repository token
        ],
    ],
);
```